**`CCR_SESSION_ACCOUNT_EMAIL`**

`CCR_SESSION_ACCOUNT_EMAIL` is an environment variable passed to wrapper scripts, which run inside a Claude Code self-hosted environment session before Claude starts. It contains the session creator's email, extracted in advance from the session token with no signature verification. Use it for labelling, for example in commit trailers, and never for auth decisions. Self-hosted environments are in public beta on Team and Enterprise plans.